Birdwatchers using a sightings app read short species profiles that the Claude API writes, and the developer has been checking them by hand against a field guide. That does not scale past a few dozen birds. Two advanced checks for hallucinations (text that is factually wrong or inconsistent with the context) spend extra requests instead.

Best-of-N verification sends the identical prompt several times and compares the results. If three runs give one wingspan and a fourth gives another, that disagreement could point to a hallucination.

Iterative refinement feeds one finished profile into a follow-up prompt and asks Claude to verify or expand on what it said, which can catch and correct inconsistencies:

```text
Here is a profile you wrote:
<profile>
{{PROFILE}}
</profile>
Verify each statement and correct anything inconsistent.
```

Both checks reduce hallucinations without removing them entirely, so critical details still need validation.